**Giving Claude the real diff instead of a guess**

Ingrid, a data engineer, wants summaries of her uncommitted work. Her workaround is to run `git diff HEAD` in a terminal, copy the output and paste it into Claude Code above her question.

Dynamic context injection in a Claude Code skill removes the copying. In a skill's `SKILL.md` file, a line with `!` followed by a command in backticks is run by Claude Code, which replaces the line with the command's output before Claude sees the skill content. She saves this as `~/.claude/skills/summarize-changes/SKILL.md`:

```yaml
---
description: Summarizes uncommitted changes and flags anything risky. Use when the user asks what changed.
---

## Current changes

!`git diff HEAD`

## Instructions

Summarize the changes above, then list any risks.
```

The instructions arrive with the current diff already inlined, so the response is grounded in her actual working tree rather than what Claude can guess from open files.